Ethical AI use is continuous, in the view of the Claude Academy course AI Fluency for K-12 Educators. In the ethics lesson, educators draft personal commitments about how they will and won't use AI, and the course tells them to return to those commitments later. It names three kinds of change that call for another look: changes in the students, in the educator's context and in the tools.